A contractor named Dev is adding live video consultations to an interior design studio's booking app. His codebase uses `async` and `await` everywhere, and he wants to know whether joining a Zoom meeting can be written the same way or whether he will be passing functions around to be called later.

It depends on which view of the Zoom Meeting SDK for Web he picks. According to the zoom-meeting-sdk-web skill in the partner-built Zoom plugin (anthropics/knowledge-work-plugins), Client View, the full-page option, has an API built on callbacks. Component View, the embeddable option, has an API built on Promises, so its calls can be awaited. The skill's Component View example does this:

```ts
import ZoomMtgEmbedded from '@zoom/meetingsdk/embedded';

const client = ZoomMtgEmbedded.createClient();

// after awaiting client.init()
await client.join({
  signature,
  sdkKey,
  meetingNumber,
  userName,
  password,
});
```

Component View matches Dev's existing style, while Client View would mean working with callbacks.